**Why am I getting API charges when I have a Claude subscription?**

*I'm on Max, so I assumed Claude Code always draws from my plan. But I'm seeing API usage charges. Doesn't the subscription take priority over everything else?*

It doesn't, and an environment variable is the first thing to check. If `ANTHROPIC_API_KEY` is set on your system, Claude Code authenticates with that API key in place of your Claude subscription. The work is then charged as API usage and doesn't come out of the usage included in your plan. This behavior isn't particular to Max: it holds for Pro, Max, Ultra, Team, and Enterprise plans. Look at whether that variable is set on the system where you run Claude Code.